A sales lead named Greta set up several recurring jobs in her private one-to-one Slack conversation with Claude, and she forwards the useful results to her team by hand. She is leaving the company next month, and her successor asks whether those jobs will continue.

They won't once her access ends. In Claude Tag these jobs are routines, work that Claude runs on a schedule. Routines a person sets up in a one-to-one direct message with Claude belong to that person's account, and they are turned off when the person is removed from the Claude organization.

For work the team still needs, Greta or her successor should set the routine up in a team channel that Claude is in. A channel's routines keep running when their creator leaves the channel, is removed from the Claude organization, or has their Slack account deactivated.